# Briefing for a Product Manager: Letting Claude Operate Software

You asked what our engineers mean by "computer use" and "browser use." Both are toolsets on the Claude API, and both changed on August 19, 2026.

**Computer use.** This tool left beta on the Claude API that day under the name `computer_toolset_20260801`. Requests stopped needing a beta header. Claude could issue batch actions, meaning several actions within a single turn. The `zoom` capability came switched on by default, and each member of the toolset could be configured separately through `configs`.

**Browser use.** This one was new, launched as `browser_toolset_20260801`. Its territory was a browser viewport, where computer use has a whole desktop. It also read the page directly, seeing the accessibility tree, the elements, the forms, and the tabs.

**What the browser tool added.** Screenshot-and-click control was the base. On top of it came element references, form input, tab management, download reporting, and file upload. File upload was opt-in, so a feature that attaches documents to a web form depends on our choosing to enable it.

**What we would have to run.** Browser use launched as a client toolset: our application hosts the browser that Claude drives. Plan for that work in the estimate.

**Where and with which models.** On the Claude API, both toolsets supported Claude Fable 5, Claude Mythos 5, Claude Opus 5, Claude Sonnet 5, and Claude Opus 4.8. Google Cloud followed on August 20, 2026 for those same five models. The `tools` entries in a request, which declare what Claude may use, were identical on the two platforms, so tool declarations written for one carry over to the other.